Years of C# code sit behind a desktop tool that a print shop uses to prepare job tickets. Its maintainer now wants an agent to check incoming orders, and has started declaring her own request and response classes for the purpose.

She can drop those classes in favor of the Anthropic C# SDK, which ships as a NuGet package. NuGet is the package manager for C# projects. The SDK includes beta support for Claude Managed Agents, the Claude Platform feature built from agents, sessions and environments, and its classes for that feature are the `BetaManagedAgents*` types, all starting with `BetaManagedAgents`.

The code lives in the `anthropic-sdk-csharp` repository at `https://github.com/anthropics/anthropic-sdk-csharp`. A search there for `BetaManagedAgents` turns up the class names and method signatures she needs.